Anthropic's article "The path to an AI-native SDLC" warns that after a team fixes one bottleneck, a new one often appears. It cites Anthropic's Deputy CISO, who wrote that, in his experience, test and CI is the most painful bottleneck for engineering teams that make this change. The article treats each bottleneck as one step closer to an AI-native software development lifecycle.